At the stage of an advance notice of proposed rulemaking (ANPR) or request for information (RFI), three questions are put in front of counsel. Which policies will likely need changing later, once a final rule issues? Do the issue areas overlap with the company's practice enough to warrant a comment letter? What is the comment deadline, and who owns the decision to comment? The owner comes from the plugin's CLAUDE.md config file. Together the answers form the pre-positioning analysis defined by `policy-diff`, a skill of the regulatory-legal plugin in Anthropic's claude-for-legal repository.